**A new policy file displaces an existing policy**

Ibrahim, a systems administrator, adds a managed settings file to laptops that had no admin source before. It holds a single rule that stops on-device Code sessions in the Claude desktop app. Afterward, the limits on outbound connections that the app used to supply no longer seem to apply.

His file sets `disableDesktopLocalSessions` (Claude Desktop v1.37937.0 or later):

```json
{
  "disableDesktopLocalSessions": true
}
```

This side effect can occur when the deployment adds a device's first admin source. In that case Claude Code can stop applying the policy that Claude Desktop supplies, such as its egress allowlist. To keep that policy, Ibrahim has to let the embedding host, here Claude Desktop, add policy. On the remaining laptops, he should check whether his file would be the first admin source and arrange this as part of the rollout.